# Timeline: retiring a ticket agent's access, moment by moment

An agent on self-hosted Claude Managed Agents calls a tickets MCP server through a workload authorization grant (beta), the mechanism by which the server gets an OAuth access token for each agent. The team decides to end that access. This timeline follows what is true after each action.

**Before anything changes.** The `wag` credential and its vault stay where they are throughout. Deleting or archiving either one would make running sessions call the MCP server with another credential or with none.

**Entries removed.** The developer strips the MCP server's entries and toolsets from the agent and from each subagent that any version of the agent lists. From here, new calls under the grant fail. A call that was already running can still finish.

**Authorization server updated.** It now refuses the agent and those subagents, and their tokens are revoked. The effect isn't instant. An issued token can work until it expires even after revocation, and the self-hosted servers reuse a session's token until it nears expiry, for an hour at most. During that time the session can miss the change.

**Servers restarting.** Until all servers have restarted, a held token works again if the entry comes back.

**Other credentials revoked.** Any other vault credential for the tickets MCP server is revoked at the place that issued it.

**End state.** The agent is stopped. Its author isn't, and can still use other agents that the authorization server allows.